An event designer imagines remote panelists appearing on a virtual stage with their home offices cut away, and asks whether an ordinary attendee's app could do it. The Zoom Windows Meeting SDK feature for this is alpha channel mode. It supplies a mask that can be used to remove participant backgrounds, which the Zoom plugin's raw video capture guide describes as useful for rendering meeting participants in custom virtual environments. Two requirements apply. The user enabling it must be the meeting host and hold a raw streaming token, and the mode is used together with raw data capture, where the app receives uncompressed frames. An ordinary attendee therefore cannot turn it on. The designer's app has to run as the host with that token and capture the raw video itself.